The shared mark is what ties zero data retention (ZDR) to Enterprise Frontier Safeguards (EFS) for a platform's end customers. A customer given ZDR instead of EFS is marked the same way, which puts their status in `programs.efs.status` (`Programs.Efs.Status` in C# and Go). The terms and the workspace for ZDR are its own. Scheduled tracking of the status matters because Anthropic can decline or withdraw ZDR for a marked customer, and the ZDR workspace might go on serving them without an error.